**Tool runner is active on my Claude Managed Agents session (Go SDK), but nothing prints and a call marked `ask` just sits there. Bug?**

No, the runner is doing what it was built for. The session tool runner from `client.Beta.Sessions.Events.NewToolRunner` executes allowed custom tool calls and returns their results. It never sends tool confirmations, and it never surfaces the agent's messages. An `ask` call is one that paused for your decision, and it waits until your code sends an allow or deny.

Run your own event-following function next to the runner. That function prints `BetaManagedAgentsAgentMessageEvent` content and keeps the branch that checks this condition:

```go
current.EvaluatedPermission == anthropic.BetaManagedAgentsAgentEvaluatedPermissionAsk
```

In that branch, send an `OfUserToolConfirmation` event with the allow or deny result. Don't execute the tool there, since execution belongs to the runner.